**What else loads when Claude views a file with `cat` or `grep`**

Looking at a file through the Bash tool brings more than the file's text into a Claude Code session. If Claude runs a viewing command such as `cat` or `grep` against just one file, without piping or redirecting, Claude Code also pulls in the instructions that apply to that file. Those are any subdirectory `CLAUDE.md` and any path-scoped rules covering it.